When an organization does not have Bundle Credentials enabled, an attempt to delete a Claude Tag Bundle credential through the Claude API is refused with HTTP status 403. The remaining route is claude.ai, where an organization owner is able to delete the credential. The beta Delete Bundle Credential endpoint identifies this situation with the value `claude_tag_credentials_not_enabled` in the body's `error.details.error_code` field.